To slim down outgoing requests, a developer on a chess-coaching app searches for a way to remove an identifier that rides along with each model call. The app's agent runs on a self-hosted Claude Managed Agents server, and the identifier is `metadata.user_id`.

No setting removes it. What the developer can control is its value, through `inference.metadata.user_id` (`CMA_INFERENCE__METADATA__USER_ID`). That setting holds one identifier, which goes out with every model call and is printed in the startup log. Leaving it unset makes the server send the label `cma-server`. The setting applies to the `anthropic` and `foundry` providers, and to `gateway` with `format: anthropic-messages`.

Because the field can't be turned off, anything between the server and the model has to accept it. Should the provider or a proxy reject `metadata.user_id`, every model call from the server fails.